**Q: Zoom's MCP tools cover search and recordings for me, but I also need to create meetings, react to events and handle live audio. Where does the Zoom plugin send that work?**

The `zoom-mcp` skill in the partner-built Zoom plugin for Claude lists four related skills:

- `zoom-rest-api` gives deterministic REST API access, including meeting CRUD (create, read, update, delete).
- `zoom-oauth` covers OAuth implementation patterns.
- `zoom-webhooks` handles event-driven recording and meeting workflows.
- `zoom-rtms` deals with live media and transcript streams during active meetings.

Meeting CRUD belongs in REST and is handed off from MCP, because the current Zoom MCP tool surface does not expose deterministic create, update or delete tools for meetings.